**How do I tell Zoom's Windows Meeting SDK what language people in the meeting are speaking, and where do I find the choices?**

Call `SetMeetingSpokenLanguage(int)` on the caption controller, `IClosedCaptionController`. The argument is a numeric language ID, and 0 stands for English. For the other choices, the Zoom plugin's Windows example in Anthropic's `knowledge-work-plugins` repository says to use `GetAvailableSpokenLanguageList()`, which gives all the options. The setter returns an `SDKError`, which the example checks against `SDKERR_SUCCESS`. It makes this call right after starting live transcription, using `g_captionController` as its controller pointer.

```cpp
// Set spoken language (0 = English)
// Use GetAvailableSpokenLanguageList() to get all options
SDKError err = g_captionController->SetMeetingSpokenLanguage(0);
if (err != SDKERR_SUCCESS) {
    std::cerr << "Failed to set spoken language: " << err << std::endl;
}
```